Before distributing a collector token to two hundred machines, a security engineer named Tobias asks what happens if a developer has their own export address configured. He doesn't want the token sent to a server his team never picked.

Claude Code v2.1.217 or later guards against that. When managed settings set `OTEL_EXPORTER_OTLP_HEADERS`, `OTEL_EXPORTER_OTLP_CLIENT_KEY`, or `OTEL_EXPORTER_OTLP_CLIENT_CERTIFICATE`, Claude Code removes two groups of developer-set variables at startup. The first is the per-signal versions of that credential, such as `OTEL_EXPORTER_OTLP_LOGS_HEADERS`. The second is every endpoint variable, whether generic or per-signal, because the credential would otherwise reach a collector the managed settings didn't choose. Tobias ships the token with its address:

```json
{
  "env": {
    "OTEL_EXPORTER_OTLP_ENDPOINT": "https://collector.example.com:4317",
    "OTEL_EXPORTER_OTLP_HEADERS": "Authorization=Bearer example-token"
  }
}
```

Sessions exporting to the Enterprise Admin Console's collector aren't governed by these rules.